**Having Claude write a file that does not exist yet**

Unit tests for a module often belong in a brand-new file. For that job, Claude's tool call carries the destination in `path` and the contents in `file_text`. The application recognizes the request by the `command` value `create`, which is the file-creation command of `str_replace_based_edit_tool`, the text editor tool available through the Claude Messages API. Here is an `input` that produces a small test module:

```json
{
  "command": "create",
  "path": "test_primes.py",
  "file_text": "import unittest\nimport primes\n\nclass TestPrimes(unittest.TestCase):\n    def test_is_prime(self):\n        self.assertTrue(primes.is_prime(2))\n"
}
```